**Q: Our pipelines are still on Airflow 2. I heard the Data Engineering plugin helps with moving to version 3. Did I hear that right?**

You did. The Data Engineering plugin, listed in the Claude plugin marketplace, provides dedicated upgrade assistance for migrating pipelines from Apache Airflow 2.x to Airflow 3.x. You ask for it in ordinary language, and the example in the plugin's listing works on one DAG, an Airflow pipeline definition: "Help me migrate this DAG from Airflow 2 to 3". Migration sits alongside the plugin's other Airflow features, such as DAG authoring and deployment skills.